Imagine three workspaces in one Claude Platform organization, one of them on **Legacy ZDR** (Zero Data Retention). The organization changes the data handling of one of the other two so that its Sealed Safety Data goes to customer-owned storage. Both remaining workspaces, the Legacy ZDR one among them, carry on as before. No organization-wide switch is needed, because Enterprise Frontier Safeguards (EFS, in beta) is turned on per workspace.